For the highest accuracy from a Claude ticket classifier in production, combine two techniques: add retrieved, similar examples to the prompt (retrieval-augmented generation) and ask for reasoning before the label (chain-of-thought). Sampling settings should stay at their defaults on current Claude models. The combination, called RAG w/ CoT, topped the recorded Promptfoo results at 95.59% on `claude-haiku-4-5`, and it is what the Claude Cookbook's "Classification with Claude" guide recommends for production use.